Intermediate results from a long test run, polled by the host application, were what Amazon's test platform ideally wanted from the Model Context Protocol (MCP). The design accepted for the experimental tasks feature in the `2025-11-25` specification went only partway: polling became possible, while full support was left to a possible future extension of the Task execution model. That design is SEP-1686 (Tasks), dated 2025-10-20, which openly stated that it did not fully support this use case.